At the start of a Claude project, a team can settle its build path by deciding what matters more to it: holding on to control, or passing implementation work to Anthropic. A strong preference for control points to the Messages API. A strong preference for offloading points to Claude Managed Agents. When the team wants some of each, with the agent loop and tool execution provided but the process operated in-house, the match is the Claude Agent SDK.